On Claude Models on Google Cloud (Google managed), threshold compaction is offered in beta through the Messages API. The feature has the API summarize older conversation context once input tokens reach a trigger. Supported models, grouped by family:

- Fable: Claude Fable 5.2, Claude Fable 5.1, Claude Fable 5
- Mythos: Claude Mythos 5.2, Claude Mythos 5.1, Claude Mythos 5
- Opus: Claude Opus 5.6, Claude Opus 5.5, Claude Opus 5, Claude Opus 4.8, Claude Opus 4.7, Claude Opus 4.6
- Sonnet: Claude Sonnet 5.6, Claude Sonnet 5.5, Claude Sonnet 5, Claude Sonnet 4.6
- Haiku: Claude Haiku 5.5